Claude Opus 5.5 is the model behind the token counts that Anthropic reports for its effort sweep, a test that sends one prompt at each effort level. Each figure is a range taken from three runs. The accompanying Python code sets a different model name:

```python
model="claude-opus-5-6"
```

So the reported ranges describe Claude Opus 5.5, while the program as written calls `claude-opus-5-6`. A developer's own counts depend on which prompt and which model are used.